**I'd rather not send users of my Zoom App out to a browser to authorize it. Can the whole thing happen inside the Zoom client?**

Use In-Client OAuth. The zoom-apps-sdk skill in the partner-built Zoom plugin (Anthropic's knowledge-work-plugins repository) calls it the best user experience for authorization because there is no browser redirect. Your backend supplies a `codeChallenge` and `state`, the app passes them to `zoomSdk.authorize()`, an `onAuthorized` listener receives a `code` and `state`, and the app posts those to the backend for the token exchange.

```javascript
const { codeChallenge, state } = await fetch('/api/auth/challenge').then(r => r.json());

await zoomSdk.authorize({ codeChallenge, state });

zoomSdk.addEventListener('onAuthorized', async (event) => {
  const { code, state } = event;
  await fetch('/api/auth/token', {
    method: 'POST',
    body: JSON.stringify({ code, state })
  });
});
```